# Troubleshooting: Get Artifact Activity requests

These entries cover `GET /v1/organizations/analytics/artifacts`, the beta Claude API endpoint that reports an organization's artifact creation for one day.

**A very recent date returns an error.** The data usually trails by one day, although the lag differs from query to query. Read the error text, because it names the latest available day.

**It is unclear which dates are allowed.** The `date` parameter must be present, must be a UTC date formatted YYYY-MM-DD, and cannot fall before 2026-01-01.

**The numbers changed between two fetches of the same day.** A small shift is expected. Values may be revised by a few percent during the days that follow.

**A filter causes a 400 response.** Check the dimension, which is the part before the colon in a `filter[]` value. An unsupported dimension returns 400, and this endpoint supports only `artifact_type`, `is_shared`, `product`, `rbac_group_id` and `user_id`.

**Setting `limit` does not shorten the result.** The parameter ranges from 1 to 1000 and defaults to 100, but it serves as a page size only when `group_by[]` multiplies the cube, the table of `artifact_type` and `is_shared` combinations. Without grouping, that table is finite and arrives whole.

**The `next_page` field is always null.** An ungrouped query is never paginated, so null is the correct value and nothing is missing. Cursors belong to grouped queries alone. For those, copy the opaque `next_page` string into the `page` parameter of the next request, and keep in mind that `page` is valid only together with `group_by[]`.